Daniel keeps Claude Code open in a VS Code tab while he edits files in others. More than once he has come back after twenty minutes to find that Claude had been waiting for his approval the whole time. He began clicking over to the tab every minute just to check.

Tab icon badges in Claude Code for VS Code remove the need for that. Claude Code 2.0.73, released December 19, 2025, added them with two colors. A blue badge shows pending permissions, meaning a permission request is waiting for Daniel's answer. An orange badge shows unread completions, meaning work has finished and he has not yet looked at it. He can keep editing and switch tabs when blue or orange appears. The badges were listed as a VS Code addition.